Planning Center, listed in the Claude marketplace as a way to interact with ministry data, names nineteen tools with the `people_` prefix. Beyond its form, note, list, workflow and field tools, that family also includes six more: `people_search`, `people_households`, `people_background_checks`, `people_church_campuses`, `people_current_organization` and `people_tabs`.